A high school teacher, Mr. Okafor, is organizing a field trip and can't look at his phone during class. He asks for venue research, an updated planning doc and an email to the bus company, then wonders whether the whole job will stall for hours because the email needs his okay.

In Claude Duet (research preview), the proactive agent he messages like a coworker, it won't. When Claude Duet checks with someone before an important action, like sending an email or making a purchase, it shows what it is about to do and waits for approval. If Mr. Okafor can't approve right away, Claude Duet finishes the rest of the task and brings the approval back to him later. It doesn't ask first in every case, for example when running a task he has scheduled.